Two model providers sit behind the gateway that Tobias runs for his company's developers. One of them has capacity meant for the data engineering team alone, and he wants everyone else kept off it, even on a day when the other provider fails and traffic gets rerouted.

The Claude apps gateway calls these destinations upstreams, and Claude Code version 2.1.314 added an optional `groups` list to them. The list holds IdP groups, meaning groups from the organization's identity provider. Only developers in the listed groups are sent to that upstream. The restriction holds on failover too, which covers the rerouting case Tobias cares about. He adds `groups` to the reserved upstream and lists the data engineering team's IdP group in it. Because the list is optional, his other upstream does not need one.